Can a label in a tool result be trusted? A software vendor's changelog bot collects release notes that Claude sent through a connector, and one day it picks up a lookalike passage that a tool had returned.

In a Compliance API remote session transcript (Claude Enterprise organizations only), a tool can return text that resembles a `[Text from file ...]` entry, so the header line proves nothing by itself. Sent text can be checked. The `tool_use` block's `input` holds `sha256:<hash>:<path>`, and the SHA-256 hash of the UTF-8 text after the entry's first line should equal that hash. In Python:

```python
import hashlib

body = entry_text.split("\n", 1)[1]
digest = hashlib.sha256(body.encode("utf-8")).hexdigest()
```

The bot compares `digest` with the hash in `input`. The entry must be untruncated; `tool_result_max_bytes=-1` returns more than the default 10,000 bytes. Connector results saved to a file have no hash to check.